**Domain claiming in Claude Enterprise**

Domain claiming is a Claude Enterprise feature that lets admins discover, claim, and migrate existing personal Claude accounts (Free, Pro, and Max) on a verified company domain into the organization's Enterprise workspace. It gives the organization a way to consolidate accounts on the first day of an Enterprise deployment, and it allows people who used Claude on personal accounts to keep their work. Only Enterprise plans support domain claiming. It behaves identically for plans bought directly from Anthropic and for plans bought through the AWS Marketplace.